**Testing a Code Mode redaction hook**

A redaction hook for Code Mode, the experimental Claude Code feature in which Claude writes JavaScript that makes tool calls, is a `PostToolUse` hook on the `REPL` tool. To test one, create a file that contains a value the hook redacts. Start a Code Mode session and ask Claude to read and quote the file, typing the path without `@`. Then check that Claude's reply shows your replacement text.